**Q: Three quick ones on Claude's Personal Finance: can I add my Canadian bank, use it in Claude Duet, and get my dashboard in a data export?**

No to all three at present. Personal Finance can link US banks only, so a bank in Canada or any other country can't be added. The feature isn't available in Claude Duet. Data exports don't yet include your saved Personal Finance dashboard, so an export won't capture it. Personal Finance is in beta on Pro, Max, and Ultra plans in the US only, and it runs on Claude, Claude Desktop, Claude for iOS, and Claude for Android.